Kwame runs a Model Context Protocol (MCP) server for a museum's ticket desk. Its tools can offer interactive screens, but the only place that says so is a line in his README, which no client software reads.

MCP lets a server advertise its extensions, the optional additions to the protocol that it supports. In protocol version `2026-07-28` and later, the declaration goes in the `server/discover` response under `result.capabilities.extensions`:

```json
{
  "jsonrpc": "2.0",
  "id": 1,
  "result": {
    "resultType": "complete",
    "supportedVersions": ["2026-07-28"],
    "capabilities": {
      "tools": {},
      "extensions": {
        "io.modelcontextprotocol/ui": {}
      }
    },
    "_meta": {
      "io.modelcontextprotocol/serverInfo": {
        "name": "ExampleServer",
        "version": "1.0.0"
      }
    },
    "ttlMs": 3600000,
    "cacheScope": "public"
  }
}
```

Here `io.modelcontextprotocol/ui` names the UI extension, and the empty object means no settings. Alongside the capabilities, this example response carries `resultType`, `supportedVersions`, `ttlMs`, `cacheScope` and `_meta["io.modelcontextprotocol/serverInfo"]`. On `2025-11-25` and earlier, Kwame's server would use the `initialize` response instead.